The unified Claude experience, which merges Claude chat and Claude Cowork for Claude Enterprise, builds on the enterprise controls an organization already uses if it has approved Claude chat. Those controls include single sign-on (SSO) and the Compliance API. Anthropic states that it still encrypts data in transit and at rest, and that it doesn't use the data for model training by default.